`events.list(session.id)`, reached through `client.beta.sessions` in the Anthropic TypeScript SDK, fetches the events of a Claude Managed Agents session at the moment you call it. It is the on-demand alternative to streaming. The call is awaited, the session ID is passed as the argument, and the events are iterated from the `data` property of the result. Each event exposes a `type` and an `id`.

```typescript
const events = await client.beta.sessions.events.list(session.id);
for (const event of events.data) {
  console.log(`${event.type}: ${event.id}`);
}
```